**Q: For a coding agent aiming at a pass rate in the mid-90s, is it cheaper to dial Fable 5.2 down or dial Opus 5.5 up?**

In Anthropic's measurement, raising effort on Claude Opus 5.5 cost less. The test used the 463 problems of Anthropic's SWE-bench Pro subset whose reference solutions pass without network access. Opus 5.5 solved 93.1% at its default effort, `medium`, for $0.22 USD per solved task. At `high` it solved 95.5% for $0.30 USD. Claude Fable 5.2 at `low` landed between those scores, at 94.6%, and cost $0.39 USD per solved task.

At a similar pass rate, then, Opus 5.5 costs less per solved task on these problems. The subset's scores don't compare with the public leaderboard, and Fable 5.2 has data retention requirements to check before a trial.